Amara manages a catering business, and her calendar is crowded with staff check-ins. She wants the few client meetings and due dates that matter pulled out from the rest.

The "This Week" section of the Business Pulse report does that filtering. The output template of the business-pulse skill in Anthropic's Small Business plugin defines it as a list of meetings and deadlines, and the pattern shown for its first entry names the external party and why the item matters. The template adds a two-part limit: "3–5 items max. Omit internal-only calendar noise."

For Amara, a tasting with a wedding client or a supplier's order deadline could take one of those few places. Her routine staff check-ins, being internal only, would be left out of the list.